**On-call handover: our Claude Managed Agents deployment**

You are taking over a self-hosted Claude Managed Agents installation, so the service runs on our infrastructure and not at Anthropic. Read these notes before your first shift.

*Scope.* A deployment is one or more servers, the database that they use, and our sandboxes. It can live in a cloud account or an on-premise data center. Running and securing all of it falls to us, and so does installing each release.

*If API calls or the agent loop misbehave,* start with `cma-server`. It serves the API, runs the agent loop, stores agents, sessions, and each session's history, and calls the inference provider whenever the agent needs the model.

*If a shell command or file operation misbehaves,* start with the workers. Workers poll the server for work and execute the agent's shell and file tools in our sandboxes. `cma-server` never runs those tools.

*Before restarting a server,* confirm that it is using its database, which must be PostgreSQL 16 or later. A server that has no database holds its data in memory only, and the restart would wipe it.

*One kind of agent-written code does run on the server.* With dynamic workflows, agents write scripts that execute in the server's own process, outside any sandbox. Workflows are on by default, so do not assume that someone had to enable them. Review how workflows run on the server as part of taking ownership.